**Q: When is a plain prompt enough for Claude?**

Anthropic's March 2026 guide "Skills explained" lists four situations where a prompt, meaning a natural-language instruction given during a conversation, is the right tool. One-off requests come first, such as "Summarize this article." Conversational refinement is another, where the user adjusts earlier output with something like "Make that tone more professional." A third is immediate context, illustrated by "Analyze this data and identify trends." The last is ad-hoc instructions, for example "Format this as a bulleted list." In each case the user provides direction in the moment, and the prompt does not persist into other conversations.